A finance operations manager at a group of retail brands notices an unfamiliar organization name in the company's Claude setup. She wants to know whether one of the company's own owners set it up.

The activity type to look for in the Claude Compliance API is `platform_organization_created`. It records that an owner of the organization created a Claude Console organization under the same parent organization. She asks an engineer to filter the compliance activity feed with the `activity_types[]` query parameter:

```http
GET /v1/compliance/activities?activity_types[]=platform_organization_created
```

The endpoint lists activities for the authenticated tenant, which is the caller's parent organization, or the organization itself when it has no parent. A related type describes a different event: `parent_organization_child_attached` records an organization being attached to a parent organization. The engineer pages through the results until `has_more` is `false`, since a page can be shorter than `limit` while more remain.